**Planned expansion to West and Central Africa**

Deployment of dashboards to other countries in West and Central Africa was being planned by a regional measurement advisor at the International Rescue Committee (IRC) when Anthropic published its customer story on the organization. Two further IRC teams, nutrition and economic recovery, had requested the same visualization approach. Both developments followed the IRC's pilot in Burkina Faso, where health and measurement staff used offline health dashboards built with Claude Enterprise.